**Which profile should hold `remoteFileDownloads`**

`remoteFileDownloads`, when deployed to Claude Desktop 5.1231.0 or later through device management, goes into the same profile or policy that holds the inference provider or bootstrap keys, if one exists. The key selects the files users can download from an SSH host or a WSL Code session. Because such a profile contains more than app-behavior keys, the same value also has to be set in the bootstrap response or the Enterprise Admin Console. A bootstrap server or console that omits the key overrides the profile's value.